**When copies of the coordinator are not the right helpers**

Copies of a coordinator in Claude Managed Agents (beta) share its model, system prompt and tools, so they all bring the same setup to a task. If the sub-tasks call for different skills, define one agent per skill, giving each its own model, a narrow `system` prompt and just the tools the job requires. These dedicated specialists join the roster by ID beside `{"type": "self"}`. The Python SDK example creates a test-writing specialist with the web tools turned off and builds the roster list.

```python
test_writer = client.beta.agents.create(
    name="Test writer",
    model="claude-sonnet-5-6",
    system="Write focused tests for the behavior you are given. Do not edit non-test code.",
    tools=[{"type": "agent_toolset_20260401",
            "default_config": {"enabled": True, "permission_policy": {"type": "auto"}},
            "configs": [{"name": n, "enabled": False} for n in ("web_fetch", "web_search")]}],
)

predefined_agents = [test_writer.id, {"type": "self"}]
```